Two people on the same Claude plan may find that only one of them has a usage summary in Settings, because the feature has not reached every account yet. Someone on a Team or Enterprise plan won't see it at all, since only Free, Pro, Max and Ultra plans offer it. Either situation can explain a missing Reflect entry, which is where Claude's monthly recap appears.